Fewer than three chunks may be returned for a query at Level 2 of the Claude Cookbook's RAG (retrieval augmented generation) guide, dated July 2, 2024. Two limits apply together: a cap of `k` results, 3 by default, and a minimum similarity, 0.75 by default, which a chunk must meet or exceed. Similarity is computed in Python as `np.dot(self.embeddings, query_embedding)` and candidates are considered in descending order. Each kept result is a dict containing `metadata` and `similarity`. The method that applies these rules in `SummaryIndexedVectorDB` has this signature:

```python
def search(self, query, k=3, similarity_threshold=0.75):
```